**Troubleshooting: code-review recall dropped after moving to Claude Opus 4.8**

*Symptom.* A code-review harness (the prompts and pipeline around the model) was tuned for an earlier Claude model. On Claude Opus 4.8 it reports fewer of the known bugs. Recall, the share of real bugs that get reported, has gone down, mostly on lower-severity issues. Precision, the share of reported findings that are real, may have gone up.

*Likely cause.* The harness is the probable culprit, not weaker capability. Claude Opus 4.8 is meaningfully better at finding bugs than prior models, and Anthropic's internal evals show higher recall and higher precision for it. Search the review prompt for phrases such as "only report high-severity issues," "be conservative," or "don't nitpick." Claude Opus 4.8 might obey these more faithfully than earlier models did. It can investigate the code just as deeply, identify the bugs, and then withhold whatever it judges to fall below the bar you set. The same amount of investigation turns into fewer reported findings.

*Fix.* Replace the restrictive wording with a request for coverage:

```text
Report every issue you find, including ones you are uncertain about or consider low-severity. Do not filter for importance or confidence at this stage - a separate verification step will do that.
```

This wording can be used even when no second step actually exists, although taking confidence filtering out of the finding step often helps.

*Confirm.* Run the revised prompt on a subset of your evals or test cases and keep iterating. Check that recall or the F1 score, which combines precision and recall, has improved.